**Can the agent use `/mnt/memory/` for temporary files?**

*Our self-hosted sandbox already has a writable `/mnt/memory`, so I figured the agent could drop notes in something like `/mnt/memory/tmp` and they'd get saved along with everything else. Sound right?*

That won't work. In a self-hosted Claude Managed Agents (beta) sandbox, the worker syncs the directories that belong to attached memory stores, such as `/mnt/memory/user-preferences/`. Other paths under `/mnt/memory/` are not scratch space.

The worker's file tools refuse a write to one of those outside paths. A shell command may put files there, but none of that content is ever synced to a memory store. Anything the agent should keep as a memory has to go inside a store's own directory.